**`managed_settings.sources`**

`managed_settings.sources` is an array of strings on the `claude_code.managed_settings_resolved` OpenTelemetry event, which requires Claude Code v2.1.274 or later. It lists every managed source that delivers at least one policy key, ordered highest priority first. A source is included even when its keys don't take effect under the `first-wins` source behavior. Two kinds of source are left off: one that carries only control keys, and one that Claude Code couldn't read. The array is empty when no managed source delivers a policy key.